Yusuf wrote an alert that fires whenever someone edits how employees sign in to Claude. It keeps paging him for edits in which nothing appears to be different.

Two Claude Compliance API types cover single sign-on (SSO) for a verified domain. `org_domain_sso_enforcement_updated` records a change, per surface, to the domain's single sign-on requirement. `org_domain_sso_routing_updated` records that the domain's SSO routing was saved or changed. It lists the identity provider connections that the domain's users sign in through, before and after.

A save that changed nothing also produces the routing activity, and in that case the two lists are the same. Yusuf's alert should compare them and stay quiet when they match.

```http
GET /v1/compliance/activities?activity_types[]=org_domain_sso_routing_updated
```